**Inference provider and server settings as limits on an agent**

The inference provider and the server's settings both shape what an agent can do on a self-hosted Claude Managed Agents server. The provider determines some fields of an agent definition, which covers things like the model and system prompt, and it determines which web tools exist. On the server, web tools have to be turned on before agents can search or fetch. The settings can also limit dynamic workflows in multiagent orchestration, where agents hand work to other agents, or turn those workflows off.